**Since `GetVideoCanvas()` works for cameras, I assume `user->GetShareCanvas()` is how I show a remote screen share in the Zoom Video SDK for Windows?**

That assumption is wrong, and the Zoom plugin's Windows Video SDK skill flags it as critical. This call does not work for remote screen shares:

```cpp
// WRONG - This won't work for remote screen shares!
user->GetShareCanvas()->subscribeWithView(hwnd, ...);
```

Screen share subscription works differently from video subscription. It must go through the `IZoomVideoSDKShareAction` object that the SDK passes to your `onUserShareStatusChanged` callback as `pShareAction`. Get the canvas from that object instead of from the user:

```cpp
IZoomVideoSDKCanvas* shareCanvas = pShareAction->getShareCanvas();
```

You then subscribe that canvas to your share window.